A freelance developer installed Anthropic's command-line tool a while ago and is about to set up an error-fixing demo for a client. She wants to check her versions before anything fails halfway.

The Sentry autofix quickstart in anthropics/claude-quickstarts needs three things to be in place: `@anthropic-ai/sdk` 0.125.0 or later, `jq`, and the `ant` CLI 1.34 or later. The `ant` minimum has a specific reason. Version 1.34 is the first release whose `ant apply` manages vaults, and the quickstart's setup uses `ant apply` to create the vault that holds the Sentry MCP credential for its Claude Managed Agents sessions. The README also lists Node 22.9 or later, and gives this command for installing `ant`:

```bash
brew install anthropics/tap/ant
```